**Is Claude's budget scenario chart just a static picture?**

*I figured I'd get some bars and then have to work out the implications myself. Does the chart do anything beyond that?*

It's interactive. When Claude draws budget scenarios side by side in a Claude app chat, any category that falls gets flagged, so a cut to programs stands out before you touch anything. Click one of the scenarios and a single-sentence note opens under the chart, turning the figures into what they would mean for operations. That sentence is often the one you need when explaining a scenario to a board.